**`maxAgeMs` and `otherOneShots` in `CronCreate` output (Claude Agent SDK, TypeScript)**

`maxAgeMs` and `otherOneShots` are optional fields on the result of `CronCreate`, the tool that creates a scheduled job. `maxAgeMs` is a number giving the age at which a recurring job ends, and it requires Claude Code v2.1.330 or later. `otherOneShots` applies when the new job is one-shot, meaning not recurring. It lists up to 10 other session-only one-shot jobs that haven't fired, each described by `id`, `humanSchedule` and `prompt`.

```typescript
// Excerpt of CronCreateOutput
type CronCreateOutput = {
  maxAgeMs?: number;
  otherOneShots?: Array<{ id: string; humanSchedule: string; prompt: string }>;
};
```